`BetaRefusalFallbackMiddleware` accepts its fallback models as a Python list of dicts, each with a `model` key. The class implements client-side fallback (beta) in the Claude Python SDK, resending a refused request to the listed models in order.

```python
from anthropic import Anthropic, BetaRefusalFallbackMiddleware

client = Anthropic(middleware=[BetaRefusalFallbackMiddleware([{"model": "claude-opus-4-8"}])])
```

The list holds only the models to use after a refusal. The first attempt goes to whichever model the request names in its own `model` argument, for example `claude-opus-5-5` in a `client.beta.messages.create` call.